A lawyer facing a weak point in a draft brief has three options: press it with a suggested framing, concede it and pivot to a stronger point, or drop it. Those three choices make up the flag that Claude is told to raise, marked `[review — strategic call]`, whenever an argument is undercut by contrary authority, unsupported by the facts, or resting on a stretched inference. Dressing such an argument up as solid is ruled out. The instruction comes from brief-section-drafter, a skill in the litigation-legal plugin of Anthropic's claude-for-legal repository on GitHub.